**Can Claude Platform notify my server when an enforcement action hits one of our user profiles?**

*I'd rather receive a callback than keep checking. Not sure what the feature would be called.*

The feature is called organization webhooks. You register a webhook endpoint, and it receives events about enforcement actions on your organization's user profiles.

That subject is what sets it apart from neighboring organization-level features. If you want to retrieve audit and activity data for the organization, the Compliance API does that. For tracking usage and costs, look at the Usage and Cost Analytics API, which is in beta. Organization webhooks are the one to pick for events about enforcement actions on user profiles.